**Retrying on another model from your own code**

Moving a request to a second Claude model in application code isn't a way around model limits on async tools. If the Messages API request declares the wait tool, or if it carries a running result or a late result from an async tool call, the second model needs async tool support. Confirm that support for each model in your retry logic. The requirement covers client-side fallback just as it covers models listed in the server-side `fallbacks` setting.